**Q: Does the model I pick matter for Claude's inline diagrams? I want to map out a fairly complicated system.**

It does matter. Opus performs the best at visualization tasks, so for something complex Anthropic recommends choosing a more intelligent model. This applies to custom visuals, the diagrams, charts and interactive elements that Claude builds inline in its response, available to all Claude users on web and desktop in chat and Cowork. Keep in mind that the feature is in beta: visual quality and complexity will vary, and Claude may not always choose to generate a visual when you expect one, so ask for the diagram directly.